Two Claude Managed Agents sessions created with the same bare agent ID can run different configurations if a newer agent version appeared in between, since the ID string always means the latest version. Code that needs a known version avoids this by stating it. In place of the string, `client.beta.sessions.create()` is given an object whose `type` is `"agent"`, along with `id` and `version`.

```ts
// follows the latest version
await client.beta.sessions.create({ agent: agent.id, environment_id: environmentId });

// fixed version
await client.beta.sessions.create({
  agent: { type: "agent", id: agent.id, version: agent.version },
  environment_id: environmentId,
});
```